**`oauth.authorizationUrl`, `oauth.tokenUrl` and `oauth.additionalRedirectReferrerHosts`**

These OAuth fields were added to managed MCP (Model Context Protocol) servers for third-party (3P) deployments in Claude Desktop v1.24012.0, released on 2026-07-21. `oauth.authorizationUrl` and `oauth.tokenUrl` were meant for identity providers that do not serve a discovery document. `oauth.additionalRedirectReferrerHosts` allowed sign-in callbacks from hosts other than the host of the authorization URL.